Claude for PowerPoint includes preloaded starter skills, or one-click workflows, that Anthropic shipped for the presentation-layer work following an analysis. They cover three jobs. One is building competitive landscape decks, including market positioning and peer deep-dives. Another is updating an existing deck with new information or additional data. The third is reviewing an investment banking deck for number consistency, data-narrative alignment, and language polish.